Before trying a beta part of the Claude API for a bird-identification app, a developer spends twenty minutes hunting for the exact header value that the request must carry. His `curl` test script has a variable for it, and he has to look it up again for every new beta feature he tries.

The Anthropic CLI, `ant`, takes that lookup away. It exposes each Claude API resource as a shell subcommand, and commands under the `beta:` prefix automatically get the right `anthropic-beta` header. He picks the `beta:` command for the resource, supplies the request through typed flags or YAML on stdin, and leaves the header alone.

With `curl`, he was setting `anthropic-beta` himself. Once his experiments move to `ant` commands with the `beta:` prefix, the header variable can be deleted from the test script.